Domain work on a WordPress site has its own tools in a Claude marketplace plugin. One pair, `wpcom-attach-domain-to-site` and `wpcom-detach-domain-from-site`, is named for linking a domain to a site and unlinking it. Two tools carry DNS in their names: `wpcom-domain-dns-public-check` and `wpcom-domain-dns-records`. Forwarding has three, `wpcom-domain-forwarding-delete`, `wpcom-domain-forwarding-list` and `wpcom-domain-forwarding-save`, and `wpcom-domain-details` completes the group. The plugin that lists them is WordPress, at claude.com/marketplace/plugins/wordpress-com.